**Why root runs the first egress test on a throwaway VM**

Root's traffic passes the egress rule that restricts Claude Code self-hosted runners on a Linux VM. That gives you a way to test network paths without the rule on the very same throwaway machine: execute the checks as root. This unrestricted pass is the control run of the egress check script, `egress-check.sh`, used when pointing runners at a self-hosted Agent Proxy, a public beta feature. The later pass under the rule uses the runner's own user and unit settings instead.